**How to send a raw HTTP request with a Google access token**

Calling Claude Models on Google Cloud (Anthropic managed) from cURL means supplying the credential yourself. There is no API key to look for: the offering doesn't use them, and the Claude Console won't let you create one for the Anthropic organization that setup creates. Every request instead carries a Google OAuth 2.0 access token with the scope `https://www.googleapis.com/auth/cloud-platform`.

1. Confirm that Application Default Credentials (ADC), Google's standard credential lookup, are working. This command is the check, and it prints a token you can use:

```bash
gcloud auth application-default print-access-token
```

2. Put the token in an `Authorization: Bearer` header and leave out `x-api-key`. Set `PROJECT` and `WORKSPACE` to your IDs, and `VERSION` to the `anthropic-version` value you would send to the Claude API.

```bash
curl "https://claude.googleapis.com/v1/projects/$PROJECT/locations/global/workspaces/$WORKSPACE/invoke/v1/messages" \
  -H "Authorization: Bearer $(gcloud auth application-default print-access-token)" \
  -H "anthropic-version: $VERSION" \
  -H "content-type: application/json" \
  -d '{"model": "claude-haiku-5-5", "max_tokens": 1024,
       "messages": [{"role": "user", "content": "Hello, Claude"}]}'
```

Access tokens are short-lived, so the example generates one at call time and doesn't store it.

3. Read the result with the request path in mind. The host `claude.googleapis.com` is Google Cloud's gateway. It verifies your Google Cloud credentials first. Next it looks for the IAM permission that this particular request needs, and if the caller doesn't hold it, Google Cloud answers with HTTP 403. A request that clears both checks is forwarded to Anthropic, which validates it. After a permission 403, grant the caller an IAM role with the missing permission; the request body isn't the thing to change.